Priya builds an iPhone app for a furniture retailer. The support chat runs as web content inside the app, and her Swift code has no way of knowing what happens in it. She wants a worked example of passing events from the web page to native code.

The partner-built Zoom plugin in Anthropic's knowledge-work-plugins GitHub repository has one. Its virtual-agent skill includes an iOS example file, `js-bridge-patterns.md`, at `partner-built/zoom-plugin/skills/virtual-agent/ios/examples/`. The file shows JavaScript snippets held in Swift strings, such as `exitHandlerScript` and `handoffScript`, ready to be injected into the web content. Each snippet sends events from the Zoom Campaign SDK page to iOS through `window.webkit.messageHandlers`, for example:

```swift
let handoffScript = """
window.addEventListener('support_handoff', (e) => {
  window.webkit.messageHandlers.support_handoff.postMessage(JSON.stringify(e.detail));
});
"""
```

Priya can start from these scripts for exit, general events and handoff.